No approval gate stands between a commit and the agent when skills come from source control. Suppose a maintainer merges an outsider's PR that also rewrites a skill file. A Claude Managed Agents (beta) session that starts with that commit checked out loads the changed text as agent instructions, and nobody is asked to review it first. A contributor or a compromised dependency has the same route in. The content at stake is the repository's `.claude/skills/` directory, so limit `github_repository` mounts to trusted repositories.